**How Claude weighs system instructions that arrive mid-conversation**

The Claude Messages API accepts system instructions in two places. The top-level `system` field sits ahead of every message. A mid-conversation system message is an entry in the `messages` array whose `role` is `"system"`. Its `content` is either a plain string or a list of content blocks, exactly as in a `user` or `assistant` turn, and its instruction takes effect at its position and continues forward from there.

Both mechanisms can appear in one request, and they serve different purposes. Anything that should hold from the first turn to the last belongs in the top-level field. A `role: "system"` message suits an instruction that becomes relevant only later, or one that the developer wants to add while keeping the prefix stored by prompt caching valid.

Since several system instructions can coexist, the API defines an order of precedence for conflicts. A later system message wins over an earlier one. A mid-conversation system message also wins over the top-level `system` field, for the turns that come after it.

```json
{
  "system": "Reply in English.",
  "messages": [
    { "role": "user", "content": "Summarize the release notes." },
    { "role": "assistant", "content": "The release adds two export formats." },
    { "role": "user", "content": "Describe the first format." },
    { "role": "system", "content": "The interface language is now French. Reply in French." }
  ]
}
```

In this request fragment, the two system instructions disagree about language. The French instruction arrives mid-conversation, so it governs the next reply. If the application appended a further system message several turns later that switched to German, that newer message would take precedence over the French one.

The feature is stable on the models that support it, which include `claude-opus-5-6`, `claude-sonnet-5-6` and `claude-opus-4-8`.